**What a user must supply for an LSEG carry analysis**

Only a currency pair, such as USDJPY, EURUSD or AUDUSD, is needed to start a carry trade evaluation in the LSEG Financial Analytics Plugin. If the user names no target tenor, 3M is used, and if no valuation date is given, the analysis is run as of today. These rules belong to the plugin's `/analyze-fx-carry` command, whose argument hint, `<currency pair e.g. USDJPY> [tenor e.g. 3M]`, shows the pair first and the optional tenor in square brackets.